**Q:** I figured 70% would get me through the final quiz for AI Fluency for pK–12 Educators, like most of the professional development I've done. Is that right?

**A:** No, the bar is higher than that. On Claude Academy, the final quiz of AI Fluency for pK–12 Educators is passed with a score of 80% or higher, so 70% would not be enough. A perfect score is not required either. The quiz has 8 questions covering AI Fluency, the shortcomings of generative AI, the 4Ds in school scenarios and student data protection. Reaching 80% or more is what gets the completion badge added to your account.